**A registry value holds one thing. So how am I supposed to give Claude Desktop on 3P a list of models or a set of headers?**

Encode the JSON as a string. In a macOS profile or Windows registry policy for Claude Desktop on third-party (3P), array- and object-typed values are written like this:

- **String array**: `["claude-sonnet-5","claude-opus-5"]`
- **Enum array**, using values the key's reference entry lists: `["userPrompts","toolDetails"]`
- **Name-to-value object**: `{"X-Org-Id":"team1"}`
- **Object with defined fields**: a JSON object holding the fields the key's entry lists, as for `inferenceIdpOidc`
- **Array of objects**: a JSON array of objects, as for `managedMcpServers`

In each case the complete JSON text goes into one string value. The configuration reference tells you which type a given key has.